A Go developer who raises `MaxTokens` before continuing a paused turn may pay for an additional prompt cache write if the application runs on Claude Models on Google Cloud (Google managed). The same goes for `MaxTokens` in C#, `.maxTokens()` in Java and `maxTokens` in PHP, all of which set `max_tokens`. On that platform, the order of the JSON fields in the request can have the same effect. Both are platform differences in how the beta Resumable Messages feature counts usage.